**User control mechanisms for MCP tools**

Tools in the Model Context Protocol (MCP) are functions that a model calls and an MCP server runs. For trust and safety, an application that uses them can give users control through mechanisms such as these:

- Showing the available tools in the UI, so that users decide whether a tool is available in a specific interaction.
- Presenting an approval dialog for an individual tool execution.
- Offering permission settings that pre-approve certain safe operations.
- Keeping activity logs that show every tool execution together with its result.

These are options that an application can implement.